No capability was gained or lost between the first and second versions of Claude's text editor tool. What differed was the model each was associated with. The version logged on March 13, 2025, when the tool got standalone documentation, was optimized for Claude Sonnet 3.7 and was called `text_editor_20250124`. Its predecessor had arrived on October 22, 2024 alongside Claude Sonnet 3.5 (since retired) under the identifier `text_editor_20241022`.